**I assumed I have to keep checking the Claude Code window to know when a long job finishes. Is that really the only option?**

No, you can have it tell you. Configure a Stop hook in Claude Code so that you receive a desktop notification when a long-running task completes. "Stop hook" is the term to look for, and here its job is to trigger that notification at the end of the task. With it in place, you can hand Claude a lengthy piece of work, turn to something else, and return when the notification appears.

For the configuration details, use the Claude Code documentation at code.claude.com/docs. Claude Code is updated frequently, so check version-specific setup there.